# How to pre-warm Claude Code when your hooks are slow

These steps use `startup()` from the TypeScript Agent SDK for an application whose SessionStart or Setup command hooks take a long time to run.

**Step 1: Check the SDK version.** Extra time for slow hooks requires v0.3.304 or later.

**Step 2: Call `startup()` at boot and omit `initializeTimeoutMs`.** That parameter caps how long the SDK waits for subprocess initialization. Leaving it out keeps the 60-second default and stops hook running time from counting against it, up to 10 minutes in total. The longest possible initialization is then 11 minutes. Writing `initializeTimeoutMs: 60000` is not equivalent to omitting it: once you set any value, it applies even while a hook is still running.

```typescript
import { startup } from "@anthropic-ai/claude-agent-sdk";

const warm = await startup({ options: { maxTurns: 3 } });
```

At this point the CLI subprocess has been spawned and has completed its initialize handshake. The variable `warm` is a `WarmQuery`, a handle that waits for a prompt and writes it to the ready process.

**Step 3: Send the prompt when it arrives.** Spawn and initialization are already paid for, so they stay off the critical path.

```typescript
for await (const message of warm.query("What files are here?")) {
  console.log(message);
}
```

**Step 4: Read early hook output in that same loop.** Messages emitted before the handshake finished were held by `startup()` and are delivered only when you call `.query()` and iterate. They include each `SessionStart` or `Setup` hook's `hook_started` message and its newest `hook_progress` message. Older progress messages from that period aren't delivered, but the newest contains the hook's full output so far.